An online furniture retailer has run its product-question chatbot on the first-party Claude API for a year. Finance now wants the spend to go through AWS, and an engineer hunts for a setting that links the current account to AWS.

That setting does not exist. Signing up for Claude Platform on AWS, the Anthropic-operated Claude API billed through AWS Marketplace, always creates a fresh Anthropic organization bound to the AWS account. An existing organization cannot be converted in place, so the retailer's first-party organization stays what it is. The new one stands apart from every organization the company already has with Anthropic, and that includes a Claude Enterprise (claude.ai) organization bought through AWS Marketplace.

The engineer should plan a cutover: sign up through the AWS Console to get the new organization first, then move the chatbot onto it.